Guzzle, when it is the PSR-18 HTTP client that the Anthropic PHP SDK discovers, is configured for streaming by the SDK automatically. That matters because streaming from the Claude API depends on a client that hands over the response body incrementally. A PSR-18 client that buffers produces a different result: the `foreach` loop over the stream yields every event at once, and only when the response has completed.